# Worked example: recovering a Claude Code MCP task after server changes

A developer starts a long export through an MCP server named `reports`. The server answers the tool call with an MCP task, meaning that it runs the job on its side while Claude Code checks on it. The developer then renames the server to `reports-v2`, changes its URL and resumes the session.

**First message.** The `/tasks` entry shows:

```
server 'reports' is not configured in this session; the task may still be running on it
```

If `reports` were a claude.ai connector that was still loading, the right move would be to wait. It isn't, so the developer restores the server under the same name, `reports`, and resumes the session again.

**Second message.** The entry now begins:

```
server 'reports' was reconfigured to a different transport since this task was created
```

The name is back, but the URL differs. The fix is to restore the earlier connection settings, such as the URL, command, args, env, headers or timeout, and then resume once more. The developer puts the old URL back.

**Third message.** The entry shows `needs a sign-in to reports`, and the developer signs in from `/mcp`. Signing in is also the response to `server '<name>' asked for a sign-in, and none was accepted within 300s`. Had the entry stayed on `reconnecting…` or shown `server '<name>' did not reconnect within 300s`, the step in `/mcp` would have been to reconnect.

**Reading the entry.** Each of these messages means Claude Code can't reach the server or the task. While one shows in `/tasks`, the export may still be running and Claude Code continues to check. Configuration messages and `300s` messages stay on the entry even after contact returns, so leftover text doesn't by itself mean that a fix failed.